**Got `has conflicting version requirements` while installing a plugin. Did I just break the plugins I already had?**

Your existing setup is untouched. Claude Code shows that message when the plugin you're installing needs a version range of a shared dependency that can't coexist with a range an installed plugin already sets. For example, plugin A is installed and requires `~2.1` of a dependency, and plugin B requires `~3.0` of the same dependency. No version satisfies both, so installing plugin B fails.

Plugin A and the dependency stay exactly as they were before the attempt. Only the new install is rejected.